**Q: I'm new here and only work on an app that hosts MCP connections. Does the tool annotations group care about my experience, and what does it do with the input?**

Host applications are one of the three sources of input that the MCP Tool Annotations Interest Group names, alongside server authors and client authors. The group collects real-world use cases from all three so that decisions about Model Context Protocol tool annotations rest on practical needs. From that material it produces problem statements and recommendations, addressed to Working Groups or to the authors of SEPs (proposals to change the MCP specification). Those recommendations cover how annotations are designed, whether they are coherent with one another, and which ones should be prioritized. They are not binding decisions.